For a tight budget quarter, an IT administrator at a design agency made every Claude Code session start at normal speed, with this setting:

```json
{
  "fastModePerSessionOptIn": true
}
```

The quarter is over and he wants to go back. He has drafted an email asking everyone to redo their personal setup, assuming that their earlier choices were wiped.

He can delete the email. `fastModePerSessionOptIn` makes fast mode, Claude Code's quicker and more expensive configuration, start off in each session, but the user's fast mode preference is still saved underneath. Removing the setting restores the default behavior: on the Anthropic API, fast mode that a user turned on in an interactive session persists across sessions on a supported model. The usual exception remains for Fable 5.2, where fast mode persists only if the user turned it on while using Fable 5.2.